The New Relic connector for Claude includes four tools for querying, time conversion and reporting. `execute_nrql_query` runs queries written in NRQL, New Relic's query language. `convert_time_period_to_epoch_ms` is a utility tool whose name describes converting a time period to epoch milliseconds. The two report tools are `generate_alert_insights_report` and `generate_user_impact_report`. All four appear in the tools list on the connector's Claude marketplace page.